A restaurant group wants Claude Enterprise to look up recipes on an internal MCP server. The developer drafts an entry named `Recipe_Tools` that points at `https://recipes.example.corp/mcp`.

An MCP tunnel, deployed on a Linux host with Docker Compose, reaches servers like this one through routes. A route pairs a name with a server's internal URL, and the tunnel stack needs at least one. The draft breaks both format rules. Names use only lowercase letters, digits, and hyphens, and the URL takes the form `scheme://host:port` with no path. The corrected entry in `config/mcp-proxy.yaml` is:

```yaml
routes:
  recipe-tools: https://recipes.example.corp:8443
```

Because this URL starts with `https://`, it also needs one of two proxy settings: `include_system_cas` or a mounted `ca_file`. The server behind the route must require OAuth.